# Code review notes: `first-mod`, a Claude Code mod with a status drawing and a chime

The mod under review counts builds, draws the count, and plays a sound. Four comments follow.

**1. The counter lives at module level.**

```js
let builds = 0
```

Claude Code re-initializes module-level variables whenever the module reloads, so this count drops back to zero on each reload. Move it into `$.state` or `$.store`.

**2. The saved count is loaded only in `session.start`.** After a user runs `/clear`, `/resume` or `/branch`, `$.state` is back at its defaults and `session.start` does not fire again. The user would see the default where the saved count should be. Add a `classic.SessionStart` hook that loads the saved value again.

**3. The `ui.render` hook returns one tree everywhere.** The terminal, the Desktop app and the VS Code extension don't necessarily draw the same elements. Compare the tree against the elements table. For any element an app lacks, test `e.surface` in the hook and return an alternative tree that this app is able to draw.

**4. A rejected `$.audio.play` call goes unreported.** In a cloud session in the Desktop app's Code tab, a rejection is one cause of silence. Catch it and log the message:

```js
try {
  // await the $.audio.play call here
} catch (error) {
  $.ui.log(error.message)
}
```

Act on the cause that the message names. If it contains `the app that shows this session can't play the clip`, ship the chime as a PCM WAV file of 1 MiB or less.